**Q: My report crashed because a project had no creator. Doesn't every project have one?**

Not always in this response. Get Chat Project Usage (`GET /v1/organizations/analytics/apps/chat/projects`, for Claude Enterprise organizations using a `read:analytics` API key) returns two nullable attribution fields per project. `created_at` is the creation time in RFC 3339 format. `created_by` describes the user who made the project, with `id`, `email_address` and a `type` that is always `user`.

If a project was deleted before its attribution was recorded, both fields are null. `created_by` has one more null case: the creator's account no longer exists. Check for null before reading `created_by.email_address` or parsing the timestamp.